# Administration features of the Anthropic TypeScript SDK, 1.11.0 to 1.20.0

Between 2026-11-19 and 2026-12-10, the Anthropic TypeScript SDK gained a series of features for administrators, most of them in the Admin API.

The series opened with version 1.11.0 (2026-11-19), which brought Claude Code managed settings into the Admin API and added the `sandbox_egress_restricted` error to that API's plugin methods. A day later, 1.12.0 (2026-11-20) contributed the `image_dimensions_too_large` error code.

Storage and data controls came next. External Storage joined the Admin API as a beta in 1.13.0 (2026-11-23), together with webhook events for two moments: external storage failure and external storage recovery. Version 1.14.0 (2026-11-24) added Google-managed data controls in two places, Google Cloud projects and user profiles, and it introduced support for compliance review cases, notices and items.

Three related resources entered the Admin API in 1.19.0 (2026-12-09): Connectors, Connector Requests and Connector Request Blocks. That version also added support for two operations on the IP allowlist, reading it and replacing it, and supplied endpoints for the repositories and plugins of Claude Tag Bundles.

Reporting closed the period. In 1.20.0 (2026-12-10), the usage and cost reports gained filtering and grouping along two new lines, by claude.ai Project and by Project tag. The Admin API gained support for Project tags in the same release, and beta telemetry destinations gained `delivery_health.traces`.

Two of these additions were marked beta when they shipped: External Storage in 1.13.0 and the telemetry destinations field in 1.20.0. An administration script that uses every feature named here needs version 1.20.0 or later.